**How to measure what context adds to an AI model's output**

This before-and-after test comes from Claude Academy's AI Capabilities and Limitations course. It shows how much a task improves when the right material is in the model's context window, the fixed-size workspace that the model can attend to.

1. **Choose a task that depends on context only you hold.** That context might be a style guide, a past example of good work, or constraints specific to your role or audience. Given upfront, such material can lift the same task from a mediocre first draft to something genuinely useful.
2. **Define "good" before running anything.** Write two or three lines describing good output, clearly enough that a stranger could evaluate a draft against them.
3. **Run the task cold.** Send the bare request with zero context and save the result.
4. **Run it again with context.** Open a fresh conversation and give the style guide, example or constraints upfront along with the same request.
5. **Compare.** Hold both outputs against your written definition and measure the gap.

A related probe tests what carries over between conversations. Teach the model something specific about your work, or correct an error it made, in a short exchange. Then start a brand-new conversation and ask a question that assumes it remembers. Without a feature such as memory or a project to carry the context across, the model begins from zero, because it does not learn from corrections and responds only to its current context.

If your tool offers memory or projects, set one up with the context from step 4, rerun the task, and compare effort and quality with the cold-start version.